# Questions and Answers: FDA Research and Templates in the Clinical Trial Protocol Skill

**Where does the skill get its FDA information?**
The clinical-trial-protocol skill in the anthropics/healthcare GitHub repository has FDA database access built in, for the purpose of researching regulatory pathways. Step 1, its research step, uses six FDA device and drug databases: 510(k), PMA, De Novo, Drugs@FDA, Orange Book and Purple Book.

**Does it search the open web for FDA data?**
No. All of these databases are reached through direct FDA database URLs, with no generic web searches.

**How does the pathway research appear in the output?**
The research summary that Research Only mode produces contains this block:

```markdown
## FDA Regulatory Pathway
- **Recommended Pathway:** [510(k), PMA, De Novo, IND, NDA, BLA, etc.]
- **Regulatory Basis:** [Rationale for pathway selection]
- **Key Requirements:** [Major regulatory considerations]
```

The recommendation is therefore paired with its rationale and its main requirements.

**How many comparable studies does the summary list?**
It calls for the top 5-10 similar trials. Every entry carries the trial's NCT ID, title, phase, status and key findings.

**What shapes the structure of the protocol itself?**
Reference templates do. The skill treats any `.md` files in its `assets/` directory as templates for protocol structure and content guidance. Detection is automatic, and the templates that are found are used dynamically.

**Is the result an FDA determination?**
It is not. The skill's README states that the tool provides preliminary clinical study protocols based on NIH/FDA guidelines and similar trials, and that it does not constitute official FDA or IRB determination or approval.